**I've never touched Zoom's REST API. What should I read, and in what order?**

The `build-zoom-rest-api-app` skill in the Zoom plugin of Anthropic's knowledge-work-plugins repository lays out a path for newcomers. It begins with API Architecture, which covers base URLs, regional URLs, the `me` keyword, ID vs UUID and time formats. Authentication Flows follows, with OAuth setup for S2S (Server-to-Server), User, PKCE and Device Code. Next is Meeting URLs vs Meeting SDK, about not mixing `join_url` with the Meeting SDK. Meeting Lifecycle then walks through Create → Update → Start → End → Delete with webhooks. The path ends at Rate Limiting Strategy, which deals with plan tiers, per-user limits and retry patterns.